**Decision guide: which Claude Agent SDK recipe answers a question about state and sessions**

The Python Claude Agent SDK offers a stateful interface, `ClaudeSDKClient`, and a stateless one, `query()`. Several recipes in the `claude_agent_sdk` folder of Anthropic's Claude Cookbooks show how conversation state is held, stored and picked up again.

**If you are unsure which interface to use,** read recipe 04, "Migrating from the OpenAI Agents SDK." It explains when `ClaudeSDKClient` fits and when `query()` does.

**If one application seems to need both,** look at recipe 06, "The Vulnerability Detection Agent." There, a `ClaudeSDKClient` session bootstraps and then interviews in order to write the threat model file `THREAT_MODEL.md`. The find, triage and report stages are separate, chained `query()` calls, and they emit JSON that conforms to a schema.

**If users need to see past conversations,** use recipe 05, "Building a Session Browser" (`05_Building_a_session_browser.ipynb`, companion code in `session_browser_demo/`). It builds a conversation-history sidebar from the SDK's on-disk session transcripts, with no parser to write. A stored session's messages can be replayed without spawning the agent.

**If a user wants to branch an old conversation,** recipe 05 also covers forking: a session is branched at any point, and the fork is resumed as a live `query()` call.

**If a job must continue across separate invocations,** follow the standalone recipe "Build a Scheduled Repository Reviewer." It takes `session_id` from `ResultMessage`, persists it, and passes `resume` on the next run. To prove that the link held, its follow-up `output_format` schema obliges the reply to repeat the previous review's id and finding ids.